Yuki maintains her team's skills for Claude Code in `.claude/skills`. After an update, she typed `/` and found every one of them listed, including a skill of internal naming notes that nobody needs to pick by hand. She wanted that one entry out of the list.

The list is the slash command menu. Claude Code 2.1.0, released January 7, 2026, made skills from `/skills/` directories visible in that menu by default. A skill opts out through its frontmatter, the block of settings at the top of the skill's file. Yuki adds this line to the naming-notes skill:

```yaml
---
user-invocable: false
---
```

With `user-invocable: false` set, that skill is left out of the slash command menu. Her other skills keep the default and remain visible there.